**Q: In the Claude Cookbook moderation pipeline, Claude makes the final approve/reject call, right? Otherwise why use a model at all?**

Claude never decides the verdict there. In the guide "Content policy enforcement with Claude", it runs in exactly two places. One is the compiler, which converts policy clauses into JSON rules. The other is the extractor, which reads a piece of content into typed fields. The decision belongs to a rules engine that contains no model. Claude is still needed because rules engines, although trustworthy, never had a way to understand prose policy or raw content. Claude fills that gap: it reads the policy as a policy person would and reads the content as a reviewer would.